The `x-api-key` header carries the API key on a cURL request to the Claude API. Its value comes from a shell environment variable, `ANTHROPIC_API_KEY`, which is exported during setup and then referenced in each command as `$ANTHROPIC_API_KEY`. Replace the placeholder `your-api-key` with the real key.

```bash
export ANTHROPIC_API_KEY="your-api-key"

curl https://api.anthropic.com/v1/messages \
  -H "Content-Type: application/json" \
  -H "x-api-key: $ANTHROPIC_API_KEY" \
  -H "anthropic-version: 2026-10-21" \
  -d '{"model":"claude-opus-5-6","max_tokens":16000,"messages":[{"role":"user","content":"Hello"}]}'
```